Model support for async tools in Claude Managed Agents comes in two lists. The Claude API and Claude Models on Google Cloud (Anthropic managed) use the same list, with 14 models. Claude Platform on AWS has its own list of 11. The three models missing from the AWS list are Claude Mythos 5.2, Claude Mythos 5.1, and Claude Mythos 5. Async tools let an agent keep working while its tool calls run, and their status is Beta on all three platforms.